The README for the knowledge graph evaluation in Anthropic's claude-cookbooks repository calls relation recall "the hard number". Commenting on a baseline recorded with `claude-haiku-4-5`, it says the extractor tends to be conservative, preferring fewer high-confidence edges (links between entities) over exhaustive coverage. The extraction prompt can be tuned for higher recall with an instruction such as "extract every stated relationship, even minor ones", but doing so trades precision for recall.